`directoryRead`, the optional setting of the `io.modelcontextprotocol/skills` extension in SEP-2640 (the Model Context Protocol Skills Extension, Final, created 2026-04-23), carries an obligation. A server that declares it MUST support `resources/directory/read` for every directory inside the skill namespaces it serves as individual files. The method itself is not tied to skills: the server MAY also offer it on any other directory resource (`mimeType` `inode/directory`) it serves, whatever the URI scheme.